Six items make up a proposal to reduce a feature flag's rollout during an incident: where the percentage stands now, where it should end, how large each step is, how long to hold at each step, which single metric to watch during a hold, and the criterion for aborting. Claude writes these down as a plan, and a human carries out the steps. Anthropic's On-Call Kit sets out this resolution pattern under "Proposing a flag ramp" in its deploy-rollout triage reference.